**10,000 tokens could become about 13,500**

A document that measured 10,000 tokens on Claude Opus 4.6, 4.5 or 4.1 could measure as much as roughly 13,500 on Claude Opus 5.6, since the increase can reach about 35 percent. If your code estimates tokens locally, check its figures against token counting. Loosen `max_tokens`, compaction triggers and cost estimates as well. The growth comes from the tokenizer used by Claude Opus 5.6.